# Design note: the shape of the federation services in anthropic-sdk-go

An admin tool built on the Anthropic Go SDK can treat federation issuers and federation rules in a parallel way, because the beta namespace `client.Beta.Organization.Federation` splits into two sub-services with matching method names. `Issuers` lives at /v1/organizations/federation_issuers and `Rules` lives at /v1/organizations/federation_rules. Both provide `New`, `Get`, `Update`, `List` and `Archive`, and `Archive` stands where a `Delete` method would otherwise be.

**Collection-level calls.** These take no ID, only a context and a params struct.

| Call | Params type | Request | Result |
|---|---|---|---|
| `Issuers.New` | `anthropic.BetaOrganizationFederationIssuerNewParams` | POST /v1/organizations/federation_issuers | `*anthropic.BetaFederationIssuer` |
| `Issuers.List` | `anthropic.BetaOrganizationFederationIssuerListParams` | GET /v1/organizations/federation_issuers | `*pagination.PageCursor[anthropic.BetaFederationIssuer]` |
| `Rules.New` | `anthropic.BetaOrganizationFederationRuleNewParams` | POST /v1/organizations/federation_rules | `*anthropic.BetaFederationRule` |
| `Rules.List` | `anthropic.BetaOrganizationFederationRuleListParams` | GET /v1/organizations/federation_rules | `*pagination.PageCursor[anthropic.BetaFederationRule]` |

**Calls on a single issuer.** `Get`, `Update` and `Archive` on `Issuers` need a `federationIssuerID` string followed by their own params struct: `BetaOrganizationFederationIssuerGetParams`, `BetaOrganizationFederationIssuerUpdateParams` and `BetaOrganizationFederationIssuerArchiveParams` respectively. `Get` is a GET and `Update` a POST on /v1/organizations/federation_issuers/{federation_issuer_id}, while `Archive` is a POST to that path with /archive appended.

All three return `*anthropic.BetaFederationIssuer`, the same type that `New` produces. One rendering function can therefore display an issuer after it has been created, fetched, updated or archived.

```go
var archiveBody anthropic.BetaOrganizationFederationIssuerArchiveParams
issuer, err := client.Beta.Organization.Federation.Issuers.Archive(ctx, federationIssuerID, archiveBody)
```